**Repeated requests after a gateway refusal**

Repeated requests after a refusal are a behavior of Claude Desktop on 3P in version 18.19841.1 or later, on any model. When the LLM gateway answers `400` or `422` with only its own text and the refused request carries thinking blocks, the session can send two more requests: first unchanged, then without the earlier thinking blocks. `x-should-retry: false` on the response doesn't rule this out. Examples include a content-filter refusal that lacks the `dlp_request_denied` code and a provider error the gateway rewrote, such as the too-long error.